**Why Terraform refuses to destroy or replace an agent**

Destroying or replacing a Claude Managed Agents agent through the Anthropic Terraform provider archives it, and by default Terraform will not do either. To go ahead, first turn the guard off in the configuration and apply that change before attempting the destroy or replacement. The guard is the `deletion_protection` argument of `anthropic_beta_agent`, which is `true` unless you write `deletion_protection = false`.